**`mcp_server_name_invalid`: what do I fix?**

Beta Claude Messages API, HTTP 400, `error.details.error_code` is `mcp_server_name_invalid`. I assumed it meant the server was down.

**Answer:** This code is about the name, not availability. The model does not accept the name of an MCP (Model Context Protocol) server that your request names. That name can appear in two places: in `mcp_servers`, or in an `mcp_tool_use` block.

Rename the server everywhere the request names it, then retry. If your request contains `mcp_tool_use` blocks that use the old name, change those along with the entry in `mcp_servers`, so that the rejected name appears nowhere in the request.